**Memory tool: who actually runs the file operations, the API or me?**

You do. The Claude API memory tool is a client-side tool. When Claude wants to save, read or change something, it makes a tool call describing the operation, and your application executes that operation locally and hands back the result. The practical upside is complete control over where the data lives and how it is stored. The Claude Cookbook's Python sample handler, for example, writes to a temporary directory by default and accepts a `base_dir` argument if you want a different location:

```python
self.base = Path(base_dir or tempfile.mkdtemp(prefix="memory_"))
```